**Routing tree (On-Call Kit, ONCALL.md)**

The routing tree in the ONCALL.md policy of Anthropic's On-Call Kit is a table mapping failure classes, with placeholders such as `{{test-failures}}`, `{{merge-queue}}` and `{{runner-infra}}`, to owner groups. The setup's Mine phase drafts it from CODEOWNERS combined with who actually responded. Conflicts are resolved in the Interview phase, and group handles must be real. One row covers anything company-blocking, which goes to `{{@escalation}}` with the note "escalate immediately". The policy has Claude mention an owner only when the tree names one for the diagnosed class (CLAUDE.md rule 12).